**Base protocol changes behind the new MCP tasks design**

The `2026-06-30` Model Context Protocol specification tied server requests to client requests (SEP-2260), added multi round-trip requests (SEP-2322), standardized HTTP headers for the Streamable HTTP transport (SEP-2243), went sessionless through explicit state handles (SEP-2567), and made MCP stateless (SEP-2575). Together with feedback from implementers of the earlier experimental feature, these changes shaped the updated tasks design. That design is set out in SEP-2663, the Tasks Extension proposal created on 2026-04-27, which omits changes made after its finalization.